Dmitri has written his first Model Context Protocol (MCP) proposal and needs to know which days to keep free around its review. MCP's SEP-3398 (accepted 2026-10-14) sets the timetable. Formal reviews of a SEP, the project's formal proposal, happen at regular Core Maintainer meetings during the review window, in four steps.

1. Two weeks ahead, release managers choose ready proposals with the Core Maintainers and publish the agenda with proposal links.
2. In the week before the meeting, reviewers comment asynchronously, while authors and sponsors reply and flag questions that need discussion.
3. At the meeting, the author, Working Group lead, or designated Core Maintainer presents the proposal, open questions, and available implementation feedback.
4. A recorded vote opens afterward, and the outcome and required follow-up are published on the SEP PR and in the queue.

Dmitri should reserve the preceding week for answering comments.